**`list_foundation_models` in Boto3**

`list_foundation_models` is a method of the Boto3 (Python) client for the `bedrock` service. Called with `byProvider="anthropic"`, it returns summaries of all the Claude models available through Amazon Bedrock under the `modelSummaries` key. Each summary's `modelId` is a base model ID, such as `anthropic.claude-opus-5-6`, and not an inference profile ID, which is the prefixed form like `global.anthropic.claude-opus-5-6`.

```python
import boto3

bedrock = boto3.client(service_name="bedrock")
response = bedrock.list_foundation_models(byProvider="anthropic")

for summary in response["modelSummaries"]:
    print(summary["modelId"])
```